If any Claude organization under a company's parent organization is HIPAA-enabled, that parent is excluded from enrolling. The same is true when Team plans are the only organizations under the parent. Those two cases block enrollment in Claude centralized management, the feature in beta on Enterprise plans for managing company-wide settings such as SSO and verified domains at admin.claude.com.